A logistics analyst wants Claude to work through a tangled shipping-cost comparison before giving its answer. She wonders whether she should spell out the reasoning steps herself or rely on something built in. Anthropic's article "Best practices for prompt engineering for 2026" (November 10, 2025) addresses this choice. It says Claude offers an extended thinking feature that automates structured reasoning, and that when this feature is available it is generally preferable to manual chain of thought (CoT) prompting, which means asking in the prompt for step-by-step reasoning before the answer.

She does not have to pick only one. The article calls the two approaches "complementary, not mutually exclusive" and says explicit CoT prompting can still be beneficial for complex tasks even when extended thinking is available. For her comparison, she can use extended thinking and still write out the stages she wants covered.